Functional options are the configuration pattern of the Anthropic Go SDK. Each function in `github.com/anthropics/anthropic-sdk-go/v2/option` returns a `RequestOption`, a closure that mutates a `RequestConfig`. Such an option has two possible homes: the argument list of `anthropic.NewClient(...)`, or the trailing arguments of an individual request. The example uses both.

```go
client := anthropic.NewClient(
	option.WithHeader("X-Some-Header", "custom_header_info"), // client level
)

message, err := client.Messages.New(context.TODO(), anthropic.MessageNewParams{
	MaxTokens: 1024,
	Messages: []anthropic.MessageParam{
		anthropic.NewUserMessage(anthropic.NewTextBlock("What is a quaternion?")),
	},
	Model: anthropic.ModelClaudeOpus5_6,
}, option.WithRequestTimeout(20*time.Second)) // request level
```